After each history compaction, a garden-planning agent on Claude Sonnet 5.5 seems to lose more reasoning. Its developer keeps a set of positions already reported, and the set grows although no new edit happened.

Under preserved thinking on the Claude API, `drop_block` discards `thinking` blocks whose earlier conversation changed and lists them in `input_transformations`, each entry with a `path`. Paths shift whenever history is truncated or compacted, so keying by `path` counts the same block again at its new index. The fix is to resolve each `path` to the block in the request body that was sent, then key it by `signature`, or by `data` for a `redacted_thinking` block. In Python, with `block` as the resolved block and `seen` as one conversation's set:

```python
seen.add(block.get("signature") or block["data"])
```

The size of `seen` is the number of distinct dropped blocks.